**Troubleshooting: a tagged section in Claude's response has no closing tag**

*Symptom.* A Python program asks Claude for several pieces of text, each wrapped in its own XML tag, and the last piece has an opening tag but no closing one.

*Likely cause.* The response reached `max_tokens`, the cap on how much output a single Messages API request can generate. Generation stops at that point even in the middle of a sentence, so a closing tag that was still to come is never written.

*A recorded case.* The Claude Cookbook notebook "Sampling responses from Claude beyond the max tokens limit", published on May 8, 2024, uses the legacy model `claude-haiku-4-5`. It set `max_tokens=4096` and asked for five stories of at least 1000 words each, in `<story_1>`, `<story_2>`, ... tags. Four stories came back complete. The fifth had only its beginning, and `<story_5>` was left open.

*How to confirm it.* Read the stop reason on the message object returned by the Anthropic Python SDK:

```python
print(message.stop_reason)
# max_tokens
```

The value `max_tokens` means that the limit ended the output.

*Fix.* The remedy depends on the model. Claude Opus 5.5, Claude Sonnet 5.5, Claude Fable 5.1 and Claude Haiku 5.5 accept much larger `max_tokens` values, up to 128K output tokens, so a single request usually suffices. If a response from one of them is still truncated, send a new user turn such as "Continue exactly where you left off." Assistant-message prefill, which means ending the request with the partial text as an assistant message, is accepted only on Claude Haiku 4.5. The four current models return a 400 for such a request.